**Q: I'm new to Claude Code. How do I tell it about our team's security rules so it has something to follow?**

Write them into your CLAUDE.md files, which Claude Code can reference. Anthropic's guide "Scaling agentic coding across your organization" calls this practice policy-as-code enforcement: you create explicit security policies in those files. The guide offers three example policies, which could appear in a CLAUDE.md file like this:

```
All database queries must use parameterized statements
API endpoints require authentication middleware
No hardcoded secrets in configuration files
```

Each example states one concrete rule: one governs how queries are written, one how API endpoints are protected, and one where secrets must not appear.